**Q: What's the reliable way to identify rows in `categories` from `getContextUsage()`? I'm on the TypeScript Agent SDK and currently compare the `name` strings.**

Switch away from `name`, which is a display label. From Agent SDK v0.3.304, each `categories` row can carry an `id`, an identifier such as `mcp_instructions`, `memory_files` or `free_space`. Match on `id` when you want one specific row. When you want to group rows, use `kind` (Agent SDK v0.3.268 or later), whose values are `"used"`, `"free"`, `"buffer"` and `"deferred"`.

Write the `id` check defensively. A later Claude Code version can send a value that your installed TypeScript types don't list, so handle an `id` you don't recognize the same way you would handle a row with no `id`.